**Stopping repositories from enabling plugins in Claude Code self-hosted sessions**

*Can a checked-out repo turn on plugins or add marketplaces, even when its settings file isn't the one in effect? And can I shut that off?*

It can, and you can. Outside a project thread, a session in a Claude Code self-hosted environment (public beta on Team and Enterprise plans) can take two keys from each repository's `.claude/settings.json`: `enabledPlugins` and `extraKnownMarketplaces`.

Start the runner with `--trust-workspace false` and Claude Code skips both keys:

```bash
claude self-hosted-runner --environment-secret-file /etc/claude/environment-secret --base-dir '<writable-dir>' --trust-workspace false
```

Check your version before relying on this, because skipping `enabledPlugins` requires Claude Code v2.1.323 or later.